A change to an agent's prompts, tools, or model should get the same treatment as a change to any other production system: review, testing against the eval suite, and a staged rollout. The route to this is fitting the agent into the release process the company already has. Anthropic's forward deployed engineering (FDE) team helps agent owners do so, and in some engagements it examines release processes and governance frameworks before the build starts, recommending adjustments that suit them to building agents.